**Finding overdue work, at-risk work and deadline risk**

A team that wants to know which work is overdue, which work is at risk and where deadlines are in danger can have an agent surface that information. The agent's reach spans monday.com boards, items, owners, projects and portfolios. This ability comes with the monday.com AI Connector, and it is stated in the monday.com listing in the Claude marketplace.